**When does the SDK ask my browser driver for its state, and what goes in the report? Only after successful actions, I'd guess.**

It asks more often than that. With the beta browser toolset in Anthropic's Python and TypeScript SDKs, the SDK calls your driver's `_browser_state` (Python) or `browserState` (TypeScript) after every call that returns a result, and refused and failed calls count.

Your report lists every open tab. It also says what changed since the previous report, with all of these placed in `state_changes`:

- tabs that were opened
- download events
- each navigation that your driver's request hook blocked, as a `BetaNavigationRefused`
- each native dialog that your driver dismissed, as a `BetaDialogDismissed`